**I'm new to Enterprise Frontier Safeguards and keep seeing "customer-owned storage." Is that just a private area that Anthropic hosts for us?**

No, Anthropic doesn't host it. In Enterprise Frontier Safeguards (EFS, in beta), customer-owned storage means that a workspace's data goes into a bucket that lives in your own cloud account, in place of Anthropic-managed storage. The bucket is an Amazon S3 bucket or a Google Cloud Storage bucket that you create yourself. You also create the encryption key that protects it, and you give Anthropic access through roles (on S3) or through grants to Anthropic's accounts (on Google Cloud Storage).